**I found breakout room examples that call methods on `ZoomMtg`. My app uses Component View, so the same methods should be there too, yes?**

Don't count on it. `ZoomMtg` belongs to Client View in the Zoom Meeting SDK for web, while Component View uses `ZoomMtgEmbedded`. The Component View breakout rooms reference in the partner-built Zoom plugin, in Anthropic's `knowledge-work-plugins` repository, notes that Client View examples often show breakout room API methods on `ZoomMtg`. It also warns "don't assume parity" between the views. An example written for Client View therefore doesn't establish that Component View has the method. Identify your exact SDK version and view, then confirm whether the API you need exists for that view.